**Q: I'm new to this. Claude Code is signed in and my directory connector is set up. What do I type to try a file transfer, and how do I know it worked?**

At the prompt of an interactive Claude Code session, ask Claude to send a test file to your tool. Pick a file from the folder where you started Claude Code. To try the other direction, ask Claude to get a file from your tool. Claude asks you to approve the tool call and the transfer, so approve both.

After an upload, which is a file going from Claude to the tool on your MCP server, the file is in your product. After a download, which is a file your tool returns to Claude, your storage has served a `GET` for that file.